A Model Context Protocol (MCP) client may see a server's tools, resources or prompts change after a new deployment or an auth change, but not because of which session or connection it is using. That independence comes from SEP-2567 (created 2026-03-11), which removes sessions and so leaves `tools/list`, `resources/list` and `prompts/list` without any per-session or per-connection scope. Caching and invalidation mechanics for the changes that remain possible are outside SEP-2567 and are covered by SEP-2549.